**Halfway through a batch of invites to Claude Enterprise, every call began failing with 400. The addresses are all new. Could we be out of seats, and what do I do?**

If your plan draws members from a finite seat pool, that's a likely cause. Each invite created with the Admin API's `POST /v1/organizations/invites` automatically claims a seat from the lowest tier that still has availability. You can't steer this, because the API has no tier parameter. Once no seat is free, the request returns a 400 error; it never buys a seat on your behalf. Retrying right away won't help. Add seats through the organization's plan management first, then send the remaining invites again.